**Q: For high school, I'd expect a lesson to define the notation up front in the Launch. Is that what `k12-lesson-plan-creation` does? And what about the younger grades?**

It asks for the opposite. For math lessons where Illustrative Mathematics is not confirmed, Anthropic's `k12-lesson-plan-creation` skill has grades 9–12 use mathematical modeling and formalize notation in Synthesize, not Launch. Synthesize is the fourth phase of the sequence Launch → Explore → Discuss → Synthesize → Exit Ticket. The other bands above grade 2 have their own approaches. Grades 3–5 are problem-based with gradual release, and use array/area models in the Discuss phase. Grades 6–8 are also problem-based, working with ratio tables, double number lines and coordinate graphs.